**IPv6 loopback as a redirect on a published Sign in with Claude app. Allowed without DNS stuff?**

Yes, provided the app isn't currently in review. Adding a redirect URI on `[::1]` requires no proven domain and starts no review, and the same holds for `localhost` and `127.0.0.1`. Two other edits get identical treatment on a live app: removing redirect URIs and changing their order.

Check the app's status in the Claude Console first. While Anthropic is reviewing the app, any redirect URI change, including these, needs the homepage on a proven domain, which is a domain you verified with a DNS TXT record. Sign in with Claude is a beta service, so these rules can change.